The datapack-builder skill, part of the investment-banking plugin in Anthropic's financial-services GitHub repository, turns company financial data into standardized Excel workbooks called data packs. It adapts the metrics that it collects to the industry. For real estate and hospitality companies, it lists these key metrics to capture: properties, rooms and square footage; occupancy rates; ADR (Average Daily Rate); RevPAR (Revenue per Available Room); NOI (Net Operating Income); cap rates; and the FF&E reserve.